Chat and Cowork unified brings Cowork's features into claude.ai chat. The Claude Enterprise Analytics API reports most of its activity under the product value `chat_cowork_unified`, not under `chat` or `cowork`. A cost or usage report that is filtered by product omits this usage unless `products[]` includes that value. List parameters repeat once per value, so this filter covers all three:

```
products[]=chat&products[]=cowork&products[]=chat_cowork_unified
```